**The three outputs of cash-flow-snapshot compared**

Every run of the cash-flow-snapshot skill in Anthropic's small-business plugin produces three deliverables: a chat summary, an XLSX workbook and a forecast page. All three are mandatory, and the forecast page accompanies the chat summary rather than replacing it. Each presents the 30/60/90-day forecast differently.

| Output | How the forecast appears |
|---|---|
| Chat summary | A markdown table in the conversation |
| Workbook, Summary sheet | A table with confidence bands and transaction sub-rows |
| Forecast page (default form) | Stat tiles on an HTML page |

In chat, the skill tells Claude to use a markdown table and not a fenced code block. Its stated reason is that the chat surface renders markdown tables, whereas a fenced block appears as raw monospace text.

The workbook's Summary sheet is designed for checking. Under each window row it expands inline sub-rows listing the individual transactions behind the total, inflows in green and outflows in red, so the estimates can be audited without leaving the sheet.

The forecast page follows the `Output preference` stored in the owner's `## Business context` block and never defaults to a markdown file. Its default form, also used when the preference is "best for skill", is a visual HTML artifact. Each window's net is a stat tile with the confidence range as its context line, the transactions sit in a table, and a small header panel shows the sources and opening balance. Each risk flag carries a status pill: critical for a projected shortfall, and warn for late-payer and thin-data flags.